Around 30 lines of frontend code, down from around 700, became enough for Vapi to put its AI agent on a new product surface. The reduction came from a modular design with three parts: a runtime router, a shared chat kernel and a pluggable UI shell. That design fixed a problem described by Vapi's Dev Seth, in which one giant system prompt with tools bolted on used up more than 50 percent of the context window before any user message arrived. The agent in question is Composer, Vapi's Claude-powered assistant for building voice agents.